UI resources are the way an MCP server declares its user interfaces in MCP Apps, the Model Context Protocol extension designed in SEP-1865 (created 2025-11-21). Each one is a predeclared resource whose URI uses the `ui://` scheme. The proposal presents this as a standardized pattern for declaring interfaces. SEP-1865 records the accepted design only, and the current MCP specification is authoritative for present requirements.